**I'm new to this. In Claude for Legal, what is the difference between a plugin and a skill, and do I have to compile anything?**

A plugin is a self-contained practice-area bundle that lives in `<plugin>/` and holds skills, agents, hooks and a template practice profile. A skill is one piece inside it, stored at `<plugin>/skills/<skill>/SKILL.md`, containing domain expertise, conventions and step-by-step methods.

Skills get used in two ways. Claude draws on them automatically when they are relevant, and you can trigger them explicitly as slash actions such as `/commercial-legal:review`, `/privacy-legal:dsar-response` and `/litigation-legal:claim-chart`.

There is nothing to compile. The README describes everything as markdown and JSON, with no build step.